Verified ledger breaks reach Month-End Closer as a new steering event, routed either by `scripts/orchestrate.py` or by a Temporal or Airflow worker that the deploying team runs. Anyone building this routing can study that script for its allowlist and payload-validation pattern. What gets routed is a `handoff_request` naming `month-end-closer`, placed in the final output of the orchestrator of Anthropic's GL Reconciler managed-agent template (anthropics/financial-services).